The alts-brief skill of Anthropic's Claude for Financial Advisors plugin separates a zero from "not reported". When a figure comes back empty or zero from a platform that doesn't carry it, the cell is marked "not available", never `$0` or `0%`. The skill's example is "$0 unfunded", which tells an advisor the commitment is fully drawn, a different and possibly wrong statement. A zero is entered only when the platform reports it as a real value for that field.